# Troubleshooting: features missing in a HIPAA-ready Claude Enterprise organization

Members of a Claude Enterprise organization with HIPAA enabled may find some features switched off or absent. The cause differs by feature, and so does the fix.

**Skills are off.**
This is the default in organizations that have enabled HIPAA. An Owner can switch on **Skills** under **Organization settings > Plugins & skills**, in the "Policy" tab. Anthropic's Business Associate Agreement (BAA) does not cover Skills, and the administrators who enable them take responsibility for their workforce using them in compliance with applicable legal obligations.

**Claude in Chrome is off.**
It also starts disabled once HIPAA is enabled. An Owner turns it on in **Organization settings > Claude in Chrome**. Data sent to third parties through Claude in Chrome falls outside the BAA, and the same administrator responsibility for compliant use applies.

**Cowork in the cloud or Dispatch can't be used.**
Check whether the Primary Owner has applied the HIPAA configuration to Claude Code (local mode) and Cowork (local mode), the setting that brings sessions on a member's own computer under the BAA. With that configuration in place, neither Cowork in the cloud nor Dispatch is available. Without it, both can be used, but the BAA covers neither.

**Claude Design, Claude Slides, or Claude Docs doesn't appear.**
These three products are in beta and are not available yet for HIPAA-ready organizations.